`$CLAUDE_HEALTHCARE_DATA` is an environment variable used by Anthropic's Claude for Healthcare plugin. It overrides the parent directory for the plugin's local data, which is `~/.claude/data/healthcare` by default. The variable replaces only the parent: each component still appends its own name, so the effective location has this shape:

```
$CLAUDE_HEALTHCARE_DATA/<component-name>/
```

A component's name here is the name of its MCP server.